`stop_reason: budget_reached` is what a Claude Managed Agents session reports when it pauses at its spending cap. It applies to sessions created with a budget. Ahead of each model request, the platform compares consumed list cost with the cap, and it pauses the thread if the cap has been reached. The session then becomes idle. It is not terminated, so updating the budget lets the paused work continue.